**Default data retention on Claude Enterprise**

The default for chat and project data in a Claude Enterprise organization is indefinite retention. That default holds unless a custom retention period is set, meaning a chosen length of time after which Claude deletes the data. An Owner or Primary Owner sets such a period through the custom data retention controls, with a minimum of 30 days. Saving it permanently deletes, right away, any existing data that lies outside the period.